Residential broadband, wireless and video, and commercial services are the parts of the core business at Cox Communications where a restart of growth would be huge, in the judgment of the company's president. He framed this against what he called one of the toughest challenges: finding new sources of profitable growth. The president, Mark Greatrex, gave this view in the June 25, 2026 Q&A between Cox's leaders and Anthropic.